**What the `expected` field holds in a Claude app eval**

An eval for an application built on the Claude API has three parts: a set of input examples, a way to run the app on each input, and a way to grade each output. Most cases store an `expected` field next to the input. The name suggests a ground-truth answer, but the field's contents depend on the grading method.

| Grading method | Contents of `expected` |
|---|---|
| Programmatic check (exact match, fixed label, schema validation) | The literal target |
| Pairwise comparison (a judge model picks the better of two outputs) | The baseline response to compare against |
| Pointwise rubric (a judge model scores one output against criteria) | Possibly the per-case rubric text that the judge reads |

The grader is chosen first, and the shape of `expected` follows from it. Working the other way around lets a data format dictate how quality is measured.

The makeup of the input set affects the reported metrics too. Take a classifier that flags support tickets as urgent, tested on both urgent and routine tickets. Because that set has positives and negatives, the eval should report confusion-matrix metrics, namely precision, recall and specificity. Accuracy should not be the only number.

When `expected` carries rubric text, that text needs fact-checking of its own. A criterion such as "the API returns field X" makes a claim that is either true or false, and it should be verified against docs or code before it becomes part of the eval. Rubrics are as prone to hallucination as any other generated text.

Finally, run the grader on a handful of cases and read each grade beside its output. A rubric can read sensibly in the abstract and still reward the wrong thing, and watching what it does is the only way to find out.